An architect at a small agency is sketching how a client's event app will track whether a user is in a Zoom call, on both Android and iPhone. His first draft assumes the video library will push a steady stream of updates that the app simply listens to.

The Zoom plugin, a partner-built Claude plugin in the anthropics/knowledge-work-plugins repository, points to a different design in its native bridge notes. They say the Zoom Meeting SDK React Native wrapper currently behaves as a command-based API with limited cross-platform event exposure: the app issues calls such as `joinMeeting` and `startMeeting` and receives results. On Android, the bridge's event emitter list is currently empty.

The notes' instruction reads: "Build app-level state handling around command results and native UI transitions." His app should keep its own meeting state, updated from Android's numeric result codes, iOS's resolved or rejected promises, and native UI transitions.